**Q: I assumed the MCP HTTP headers in SEP-2243 only help load balancers. Is there anything in it for monitoring or security tooling?**

Yes, routing is only part of the motivation. SEP-2243, the Model Context Protocol (MCP) proposal created on 2026-02-04 for the Streamable HTTP transport, names two more groups that are held back when MCP fields live only in the JSON-RPC body. Observability tools get limited visibility into MCP traffic patterns. Rate limiters and web application firewalls (WAFs) cannot apply policies based on MCP-specific fields.

Mirroring fields such as the method into headers like `Mcp-Method` lets these tools work with MCP traffic through mechanisms they already support. The SEP is a Final historical record, so confirm present requirements in the current MCP specification.